**Q: My meeting is later today. I figure the Common Room weekly prep skill will still stop to confirm with me and then build the whole brief?**

It does neither of those for a same-day meeting. The briefing guide for the Common Room plugin's weekly-prep-brief skill tells Claude to skip confirmation in this case and produce a compressed version. That version has three parts: a company snapshot, the top signals, and 1-2 talking points. Claude is also told to mark the result as "[Quick Prep]", a label that identifies it as the compressed form. The rule is one of the edge cases listed in the skill's `briefing-guide.md` reference file.